**`KillShell` and `KillBash`**

`KillShell` and `KillBash` are the previous names of `TaskStop`, the built-in tool that stops a background task. Both remain usable. Permission rules accept them, hook matchers accept them, and so do three Python Agent SDK options: `tools`, `allowed_tools`, and `disallowed_tools`. The tool's current name is `TaskStop`.

```python
from claude_agent_sdk import ClaudeAgentOptions

current = ClaudeAgentOptions(allowed_tools=["TaskStop"])
previous = ClaudeAgentOptions(allowed_tools=["KillShell"])  # previous name, still usable
```